# Deciding when to use a Claude limit reset

A limit reset, which Anthropic occasionally gives to eligible Claude plans, restores usage at a moment that you choose. You can use it before reaching a limit, but you can't take it back afterward. These questions help with the timing.

**Which limit does your reset restore?** Read the type shown on the offer. A five-hour reset brings the five-hour session limit back to full, and a weekly reset brings the weekly usage limit back to full. Both take effect right away. Match the reset to the limit that you are running low on.

**How much of that limit have you spent?** Nothing forces you to wait until you hit the limit. Since a five-hour or weekly reset returns its limit to full, it gives back more when more of that limit has been spent.

**When is your regular weekly reset?** Using a limit reset leaves the weekly schedule alone, so weekly limits reset on their usual day and time regardless. Suppose that your weekly limit resets on Friday. If you use a weekly reset on Thursday, the limit goes back to full on Thursday and the regular reset still arrives on Friday. Running out on Tuesday makes a stronger case, because the regular reset is days away.

**Are you sure?** A reset that has been used can't be undone, so settle the timing before you confirm.